API keys, Claude API access tokens and a self-hosted worker's cloud credentials belong somewhere that scripts in a Claude Managed Agents setup cannot get to. With any one of them, a script is able to grant approval to its own tool call. It does so by sending a `user.tool_confirmation`, the approval event, which the Python reference custom tool loop takes as the decision without regard to who sent it.